**Q: My understanding is that the `ant` CLI only has to escape names from the API before printing them. Other fields can go straight to the terminal, can't they?**

No, the rule is wider than names. REVIEW.md in anthropics/anthropic-cli flags as Important any text from an agent session's events, an input file or any API field that is printed to the terminal without the `termsafe` package, `render.Escape`, `timeline.Sanitize` or `%q`. The same document discourages new runtime checks of API responses, but it says plainly that "Escaping for display is not a runtime check of the value". Reviewers also report as Important a file added to `unescapedOutputFiles` in `internal/termsafe/termsafe_test.go`.